A data analyst scores a bulk run of Claude test cases and gets a number that seems off. Only later does she notice that fewer answers came back than she sent requests.

With the Batch API, the habit that prevents this is reading the batch's `request_counts` before scoring an eval run. It counts how many requests ended each way, which shows when a run came back short. One cause is expiry: a batch not done within 24 hours expires. An expired request costs nothing, but it has no answer to score. In the Python SDK, where `batch` is the batch she created, the check takes two lines:

```python
batch = client.messages.batches.retrieve(batch.id)
print(batch.request_counts)
```

If the counts show that some requests didn't succeed, she knows the answers cover only part of her suite.